**`opentelemetry.sdk.trace.export` and the other imports for console tracing in Python**

`opentelemetry.sdk.trace.export` supplies two of the five names needed to print Anthropic Python SDK spans to the console: `ConsoleSpanExporter` and `SimpleSpanProcessor`. Its parent module, `opentelemetry.sdk.trace`, supplies `TracerProvider`, the object that creates spans and passes them to the exporter. `trace` comes from the top-level `opentelemetry` package, and `Anthropic` comes from `anthropic`:

```python
from anthropic import Anthropic
from opentelemetry import trace
from opentelemetry.sdk.trace import TracerProvider
from opentelemetry.sdk.trace.export import ConsoleSpanExporter, SimpleSpanProcessor
```

An application that doesn't use the OpenTelemetry SDK yet can add it with `pip install opentelemetry-sdk`.